`client.messages.with_raw_response.create` is the raw response accessor for the Messages API in Anthropic's Python SDK. The object it returns exposes `headers`, from which `anthropic-workspace-id`, the ID of the workspace the request ran in, can be read. Before running the code, set `ANTHROPIC_API_KEY` to a key scoped to a single workspace. An Admin API key is the wrong credential here.

```python
client = anthropic.Anthropic()

response = client.messages.with_raw_response.create(
    model="claude-opus-5-6",
    max_tokens=1024,
    messages=[{"role": "user", "content": "Hello, Claude"}],
)
workspace_id = response.headers.get("anthropic-workspace-id")
print(f"Workspace ID: {workspace_id}")
```